**Q: Porting a Claude extended-output batch from Python to Go. What's `max_tokens` called over there?**

In the Go SDK it is `MaxTokens`, with a capital M, and the C# SDK spells it the same way. The Java and PHP SDKs use `maxTokens`. All of these are the same setting as Python's `max_tokens`.

The rules carry over unchanged. Extended output is a beta available only on the Message Batches API, and the `output-300k-2026-03-24` beta header raises the cap on this parameter from 128,000 to 300,000. Your model needs a batches ceiling in the output limits table. Claude Opus 5.6 and Claude Sonnet 5.6 fail above 128,000 output tokens even with the header, and the error might not show until the batch ends.